To keep Claude's legal answers from being generic, Anthropic had each of its role-based legal plugins gather four things about a team at the outset: house style, risk calibration, escalation chain and playbook. All 12 practice-area plugins in the "Claude for the legal industry" release collect this information the same way, by opening with a short setup interview.